A telecom's pipeline developer is writing a switch statement and needs a numeric operation code for each thing that can happen to an admin's statement about a security control. The input is the `org_security_control_attestation_updated` activity, a Security posture activity from Anthropic's Compliance API, mapped to the Entity Management class (`3004`) of Open Cybersecurity Schema Framework (OCSF) 1.6.0.

The activity's `action` field determines both `activity_id` and `type_uid`:

| `action` | `activity_id` | `type_uid` |
| --- | --- | --- |
| `attested` | `1` (Create) | `300401` |
| `changed` | `3` (Update) | `300403` |
| `renewed` | `3` (Update) | `300403` |
| `cleared` | `4` (Delete) | `300404` |
| `lapsed` | `11` (Deactivate) | `300411` |
| Any other value | `99` (Other) | `300499` |

The switch needs a default branch for the last row. When `action` holds an unlisted value, use `activity_id` `99` and also set `activity_name` to the `action` value.